A change of more than 10% from the previous pay period is the threshold at which Claude owes the owner an explanation of the payroll total. Claude also addresses whether the run will clear: it answers when it has cash data, and without that data it states the gap openly rather than suggesting the money is there. Both instructions come from the run review in Anthropic's payroll-prep skill, part of the small-business plugin.